Executing tools by hand means losing a safeguard. The beta tool runner in the Claude SDKs normally declines to run the calls in a turn that failed schema enforcement, a rare outcome that models later than Claude 5.5 can label `schema_enforcement_failed`. Code that pulls a call out of the message and invokes the function directly has to apply the same caution itself. Read the message's stop reason first, and go ahead only if it equals `tool_use`. The TypeScript form is:

```typescript
for await (const message of runner) {
  if (message.stop_reason === "tool_use") {
    // Execute the requested tool call.
  }
}
```